# How to Pick Scopes for Zoom CRC API Connectors and Account Settings

This guide covers Zoom's Conference Room Connector (CRC) endpoints for API Connectors and account settings, using the granular OAuth scopes listed in the Zoom plugin from Anthropic's knowledge-work-plugins repository. A granular scope names the product, action, resource and level for an endpoint. Every scope below is completed by adding `:admin` or `:master`.

**Step 1. Write down the calls your app makes.** Note the verb of each endpoint. In the CRC tables, Get and List map to `read`, Create to `write`, Update to `update` and Delete to `delete`.

**Step 2. Choose the connector scopes.**

- Get an API Connector: `crc:read:apiconnector`
- List API Connectors: `crc:read:list_apiconnectors`
- Create an API Connector: `crc:write:apiconnector`
- Update an API Connector: `crc:update:apiconnector`
- Delete an API Connector: `crc:delete:apiconnector`

**Step 3. Check whether you touch the private key.** The key is a separate resource from the connector. Getting it is listed under `crc:read:apiconnector_private_key`, and updating it is listed under `crc:update:apiconnector_private_key`.

**Step 4. Add account settings if you use them.** The Cisco/Polycom Room Account Setting has two endpoints. Getting the setting uses `crc:read:rooms_account_settings`, and updating it uses `crc:update:rooms_account_settings`.

**Step 5. Append the level.** An app that lists connectors, gets a connector's private key and gets the account setting at the `admin` level ends up with these three scopes:

```
crc:read:list_apiconnectors:admin
crc:read:apiconnector_private_key:admin
crc:read:rooms_account_settings:admin
```